A community radio station's show-planning assistant paces its own traffic by tallying tokens per minute, and the tally skips every call that condenses a long producer chat, because those calls report zero tokens.

The calls use on-demand compaction, a Messages API beta on select models (header `compact-2026-09-04`) in which a request with the `compaction` parameter returns a summary block in place of a reply. With no reply generated, the top-level `input_tokens` and `output_tokens` in `usage` are both zero. The work was not free: summarization is billed and counts toward rate limits just as any other request does.

Its usage appears in `usage.iterations`, as the `compaction` entry. The station's tally should add up the entries in `usage.iterations` for each response and stop reading the top-level fields, which understate what a conversation consumed.